"Introduction to Skills" is Notebook 1 of the Claude Skills Cookbook, stored at `notebooks/01_skills_introduction.ipynb`. It teaches the fundamentals of Claude's Skills feature through quick-start examples. Its topics are the Skills architecture, setting up the API with beta headers, creating a first Excel spreadsheet, generating PowerPoint presentations and exporting to PDF format. The cookbook's quick start tells readers to begin with this notebook.